**Q: I run a small shop and I'm new to Anthropic's Small Business plugin. Which accounting and payment tools can its invoice-chase skill pull unpaid invoices from, and does it favor one?**

The invoice-chase skill, published in the anthropics/knowledge-work-plugins GitHub repository, can draw accounts-receivable (AR) data, meaning the money customers owe you, from eight sources: MYOB, NetSuite, QuickBooks, Xero, Zoho Books, PayPal, Stripe and Airwallex. It doesn't favor one accounting ledger over another. Ledgers are treated as peers, so whichever one you have connected becomes the AR source. If you have two ledgers connected, the skill tells Claude to ask you which of them holds the invoices and to name that one.